**The fan-out step of the orchestration mode example**

The fan-out step runs a workflow's subtasks as parallel subagents in Anthropic's orchestration mode example for the Claude API. It accepts up to `MAX_TOTAL_SUBTASKS` prompts and sends each through the journal, the local file of previously saved results. At most `MAX_CONCURRENT` are in flight together, which is 10 in the Python version, while the PHP port runs them sequentially. A subagent that fails degrades to an error string, and the run carries on.

```python
MAX_CONCURRENT = 10

all_subtasks = normalize_subtasks(raw_subtasks)
subtasks = all_subtasks[:MAX_TOTAL_SUBTASKS]
```